**How do I manage ticket types for an event over the Zoom Events API?**

Four operations deal with the ticket types themselves. On the collection path, GET lists them (`getEventTicketTypes`) and POST creates one (`createTicketType`). With a ticket type ID, PATCH updates it (`updateTicketType`) and DELETE removes it (`deleteEventTicketType`):

```
GET    /zoom_events/events/{eventId}/ticket_types
POST   /zoom_events/events/{eventId}/ticket_types
PATCH  /zoom_events/events/{eventId}/ticket_types/{ticketTypeId}
DELETE /zoom_events/events/{eventId}/ticket_types/{ticketTypeId}
```

The Ticket Types tag of the Zoom Events API has eight operations in all, and the other four list and update registration questions. The Events reference in the Zoom plugin for Claude shows no GET on the `{ticketTypeId}` path itself.